The status of structured outputs is stable, both as a feature and on each platform that offers it. Structured outputs makes Claude's response follow a JSON schema sent with the request. The platforms with stable status are:

- Claude API
- Amazon Bedrock
- Amazon Bedrock (bedrock-runtime)
- Claude Platform on AWS
- Claude Models on Google Cloud (Anthropic managed)
- Claude Models on Google Cloud (Google managed)
- Microsoft Foundry